A gateway company passes Claude API access on to the developers it serves. Its retry logic resends any failed customer-billed request at the gateway's own expense, and those retries come back with `linked_billing_required`.

This error points to a restriction within Linked billing, the beta Claude Platform OAuth feature for billing requests to customers. Anthropic limits some organizations that pass along API access to billing customers. Such an organization has to bill each model request to a linked user profile, the record standing for one customer, and requests that don't are refused. Paying for a request itself isn't possible, so the fallback must go. Features unable to bill a customer, namely Message Batches and Claude Managed Agents, are unavailable too. Questions about the limit go to Anthropic support or, if the gateway has one, its Anthropic account team.